**Q: I assume someone on the Claude Code team updates the project tracker by hand before each weekly recap?**

That isn't how Kevin Martin describes it in "How the Claude Code team uses Artifacts" (December 16, 2026). Routines in Claude Tag keep the tracker up to date; a routine is a task Claude runs on a schedule. The team logs each change, which gives it a history of how things shift over time. The tracker is a living artifact, one that is maintained and revisited: people point to it when discussing where a project or program stands, refer to action items by number, and link back to it in every weekly recap.